`"sevt_abc123"` shows the form of the value that `.customToolUseId(...)` takes in the Anthropic Java SDK. It is the id of the `agent.custom_tool_use` event, which a Claude Managed Agents session (beta) emits when the agent calls a custom tool.

```java
BetaManagedAgentsUserCustomToolResultEventParams.builder()
    .customToolUseId("sevt_abc123")
    .addTextContent("All 42 tests passed.")
    .build();
```

A result with this id is appropriate only when the event's `evaluated_permission` is something other than `deny`. If the permission was `ask`, the call must have been confirmed before the tool ran and the result was produced.